**Which side fixes it: the identity provider or the settings file?**

Single sign-on for a self-hosted Claude Managed Agents server is configured in two places, often by two teams. This guide assigns each task, with Microsoft Entra ID as the provider.

**In the identity provider**

- Register the server as an API under an identifier such as `api://cma-server`, and have clients request tokens for it.
- Deal with missing groups. Entra ID omits the `groups` claim for a person who is in many groups, and that person then matches no `roles` entry on the server. Configuring Entra ID to emit only the groups assigned to the application solves this on the provider side.
- If you prefer app roles, assign them to people in Entra ID.

**In the server's settings file**

- Add the provider as an entry under `auth.issuers`.
- Put the Entra ID settings inside that entry:

```yaml
subject_claim: oid
groups_claim: roles
```

The first line is needed because Entra ID gives one person a different `sub` per client application, and without it the server would record that person as several creators. The second line is for the app role approach only: it tells the server to match app roles in place of groups. Assigning app roles is therefore a two-sided change, and neither half works alone.

**On the servers**

Restart them after adding the entry. To confirm sign-in, send `Authorization: Bearer <token>` to any route that accepts the server API key. Each request authenticated by a token is logged with `auth=oidc`, the issuer entry's `name`, and the caller's subject as `sub=`.